The skill-creator guide is stored as the reference file `skill-creator-original.md` inside the skill-development skill of the plugin-dev plugin, in the GitHub repository anthropics/claude-plugins-official. It describes how to build a skill, a self-contained package made of a SKILL.md file and optional bundled resources that extends Claude's capabilities. Its Skill Creation Process opens with four steps: Step 1, understanding the skill with concrete examples; Step 2, planning the reusable skill contents; Step 3, initializing the skill; and Step 4, editing the skill.